**Q: Runbook needs a "costs" block for Claude on Bedrock. How many links, and whose?**

Three: two written by AWS and one written by Anthropic.

* **AWS:** the Amazon Bedrock pricing page, https://aws.amazon.com/bedrock/pricing/
* **AWS:** the Bedrock pricing guide, which is AWS's pricing documentation, https://docs.aws.amazon.com/bedrock/latest/userguide/bedrock-pricing.html
* **Anthropic:** "Cloud platform pricing" in the Claude Platform documentation

Those are the pricing references for Claude on Amazon Bedrock's `bedrock-runtime` endpoint, which exposes the `InvokeModel` and `Converse` APIs. The two AWS entries have similar names, so label them "page" and "guide" in the runbook, and mark the third as Anthropic's so that readers know to look for it in the Claude Platform documentation.